`uploaded_file`, the resource type for attachments in the Claude Office add-in's `access_policies`, changes how unreadable labels are handled. As soon as any statement targets it, the add-in fails closed: an attachment whose sensitivity label can't be read is refused rather than let through. This affects Purview-encrypted packages and legacy `.xls`, `.ppt` and `.doc` files. Users who must upload those legacy formats need to convert them first.